Three engineers at a construction firm have told Dana, the owner of their Claude Enterprise organization, that they can't find anywhere to add their own reusable workflows to Claude. Their friends at a smaller company on a Team plan never had to ask anyone.

The engineers want skills, which give Claude specialized knowledge and workflows, and the plan explains the difference. On Team plans the feature is enabled by default at the organization level. On Enterprise plans an owner must check two settings. Dana opens Organization settings > Plugins & skills, clicks the "Policy" tab, and makes sure that both "Cloud code execution and file creation" (also called "Code execution and file creation") and "Skills" are enabled. A Team organization verifies the same two settings in the same place. After that, members toggle on example skills and upload their own in Customize > Skills.